**Q: I've led engineering at a couple of health tech companies, and I'm curious what got Medallion's leadership over the line on putting Claude into Slack. What did they cite?**

Medallion CTO Armaan Sarkar pointed to three things that made the company comfortable rolling out Claude Tag, Anthropic's beta Slack teammate: picking the right workstreams free of protected health information (PHI), expert review, and automated validation. Anthropic's September 14, 2026 article expands on each. The questions Claude Tag handles concern payer rules and process, not individual patients or providers. In-house experts give oversight and corrections in an auditable Slack channel. Medallion's systems then use the resulting policies to take actions that are audited and validated on their own.